Hours into a documentation session in Claude Code, technical writer Paolo notices that Claude no longer reaches for his style-guide skill. The conversation was compacted a little earlier, meaning its history was condensed. His workaround has been to quit and open a fresh session.

The command for this is `/reload-skills`. It re-sends the full skill list to Claude, which is how to get skills back after compaction. Paolo types it in the session he already has open:

```
/reload-skills
```

Claude Code 2.1.299 (October 14, 2026) improved the command's wording to state this purpose, saying that it re-sends the full skill list to Claude. When skills seem to have dropped out after a compaction, Paolo can run the command and carry on in the same conversation.